**`cmek_operation_unsupported`**

`cmek_operation_unsupported` is a beta error code of the Claude API, returned with HTTP status 400. The Beta reference explains it this way: "The request is not supported for an organization that uses customer-managed encryption keys." CMEK is the abbreviation for those keys. The accompanying `details` object is `BetaCMEKOperationUnsupportedErrorDetails`:

```
error_code: "cmek_operation_unsupported"
details: BetaCMEKOperationUnsupportedErrorDetails
  error_code: "cmek_operation_unsupported"
```